**I'm watching the primary thread of a multiagent session and want to log when my main agent delegates work and when other agents report back. Which events?**

Use two events. On the primary thread of a multiagent Claude Managed Agents (beta) session, `agent.thread_message_sent` means that the agent the session runs sent a task or a follow-up message to another agent. `agent.thread_message_received` means that another agent sent it a report or a question, so don't log every received message as finished work.

The general rule is that both names describe the thread whose stream carries the event. "Sent" means that this thread sent a message to another thread, and "received" means that a message from another thread arrived on this one.